User interviews should be open-ended rather than a search for confirmation, and a founder gets there by stress-testing assumptions against the strongest counterarguments first. Asking Claude to make the case against an idea can bring up failed competitors, negative market signals, structural obstacles, and customer behavior patterns that a supportive synthesis would have deprioritized. Anthropic's "The Founder's Playbook: Building an AI-Native Startup" gives this advice and names the practice, which it considers core at every startup stage: Claude as structured devil's advocate.